Typing `/claude-api hillclimb` opens the workflow for hill-climbing, meaning the iterative improvement of a Claude-powered app against an eval that stays fixed. An eval is a set of cases the app is run on and scored against. Every improvement attempt in this workflow is an edit to the app's own codebase. The eval is rerun after each edit and works as the constant yardstick, so one round's score can be compared with another's.